**Q: Our Enterprise Frontier Safeguards application is in review. How will we hear back, and is there anything useful to do meanwhile?**

Anthropic emails you the decision. Until then, the application's page in the Verification Portal, Anthropic's site for applying to programs, shows when to expect a decision. It also shows anything that you need to answer or try again, so check it during the wait.

Review of an application made from a vendor's link can take several weeks. If your company plans to use Enterprise Frontier Safeguards (EFS, in beta), spend that time preparing for the program requirements, because they can take time to meet. You will confirm those requirements later, when you turn on EFS and accept the terms.